**`tool_deferred_unavailable` and `turn_setup_failed`**

`tool_deferred_unavailable` and `turn_setup_failed` are `terminal_reason` values added in version 0.3.204 of the Claude Agent SDK for TypeScript. The first means that a deferred tool resume found the tool gone. That case previously produced an `is_error` result with no reason, which lifecycle sweeps read as a clean completion. The second means that the turn-input builder threw before the turn started. Both classify as dead turns, so commands consumed by them report the `command_lifecycle` state `cancelled`.